Claude can understand code files in "pretty much any programming language", in the words of Anthropic's Claude product overview page. The page's examples are Python (.py), JavaScript (.js), TypeScript (.ts), React (.jsx, .tsx), Java, C/C++, Go, Rust, Ruby, PHP, SQL and shell scripts. The list ends with "etc.", which marks it as open rather than complete.